A paralegal at a small property firm spends most afternoons reading long contracts full of fine print and legal terminology, then typing a short digest for the partner. Her colleague, who writes a little code, wants to hand the first pass to Claude but doesn't know where to begin.

The place to start is the Claude Cookbook guide "Summarization with Claude", published on August 7, 2024. It covers a range of techniques for summarizing documents with Claude and concentrates on legal documents, which matches the firm's paperwork. The colleague can work through it in order: writing effective summarization prompts, extracting specific metadata, handling documents longer than typical token limits, evaluating quality with automated methods such as ROUGE scores and custom Promptfoo evaluations, and improving results iteratively. The guide also presents its techniques as a framework that readers can apply to their own use cases beyond legal text.